Claude Startups, the program Anthropic runs for founders building companies on Claude, includes a free year of the Claude Team plan. The offer covers up to five Premium seats, and it carries a condition: it is for companies that are new to Team. Anthropic listed this benefit when it announced the program's expansion on October 6, 2026.